Claude Fable 5.2 can be reached through Anthropic directly and through cloud platforms, six options in total:

- Claude API
- Amazon Bedrock, through `bedrock-runtime`
- Claude Platform on AWS
- Claude Models on Google Cloud (Anthropic managed)
- Claude Models on Google Cloud (Google managed)
- Microsoft Foundry

Amazon Bedrock and Claude Platform on AWS are separate entries, and so are the two Google Cloud offerings, which differ in whether Anthropic or Google manages them.